A tile-layout estimator for bathroom fitters runs on an agent saved as `{id: "claude-opus-5-6", effort: "max"}`. For a one-off trial, the developer starts a session with a `model` override that keeps the same model and adds only a geography setting. She assumes that everything else stays as saved.

In Claude Managed Agents (beta), one thing does not stay: a per-session `model` override doesn't inherit the agent's `effort`. Her override omitted the field, so that session ran at the default effort level of `claude-opus-5-6`. An `effort` value inside the override sets the session's effort level, so keeping `max` means stating it again.

The corrected `agent` value for `client.beta.sessions.create` in Python:

```python
agent={
    "type": "agent_with_overrides",
    "id": "agent_abc123",
    "model": {"id": "claude-opus-5-6", "inference_geo": "us", "effort": "max"},
}
```

The same rule applies when the override switches to a different model.